**Can I switch on a customer-managed key in Claude Enterprise for a week, see how it goes, and roll back if people complain?**

There's no rollback. Adding a customer-managed encryption key (CMEK) on Claude Enterprise is irreversible: the key stays with the organization, and you can't remove it or substitute another. Should the key be deleted in Google Cloud KMS, the data it protects is beyond Anthropic's ability to recover.

The effect also reaches everyone, because adding the key turns off or changes some features for every user in the organization. Learn which features are affected before you start, and tell your users afterward.

For a trial, use a separate organization, which keeps your main one untouched while you evaluate CMEK.